**Can Claude tag an account in Leadfeeder, or only read from it?**

With the Leadfeeder plugin, Claude can act on a company as well as read about it. The `add-to-pipeline` skill, displayed as Add to Pipeline, tags a company, adds it to a list in Leadfeeder, or does both. It is meant for when you want to action a company. The plugin's listing gives example requests: "tag Acme as Hot Lead", "add Acme to my DACH-Enterprise list" and "mark Acme as Tier-1". The six skills cover the work from first signal to saved account, and this is the one that adds companies to your Leadfeeder lists.